Having told staff that a stranger followed him out of two sessions, a startup founder at Anthropic's London conference would like to stay for the afternoon talks but does not want to walk between rooms alone. The Code with Claude Code of Conduct says the conference team can provide an escort or other assistance to help a person feel safe for the remainder of the conference. If he wants outside help, the team can also assist him in contacting venue security, local law enforcement or local support services. To ask for any of this, he can speak to a staff member at the registration desk at the main entrance, where staff are available throughout Code with Claude, or write to codewithclaude@regsvc.com.